Amara builds websites for local restaurants on an iMac. She asks Claude Code to start a dev server so she can preview a menu page, but the sandboxed command can't open a port.

On macOS, `sandbox.network.allowLocalBinding` fixes this. It is a Boolean that defaults to `false`, and she turns it on in settings.json:

```json
{
  "sandbox": {
    "network": {
      "allowLocalBinding": true
    }
  }
}
```

Sandboxed commands can then listen on any local address and connect to any port on localhost. Two risks come with it. A command that listens on a non-loopback address accepts connections from other machines. A localhost service without authentication, such as a debugger, can act for the command outside the sandbox. On Linux and WSL2 the key has no effect.